**Q: The community MCP I found has a free licence, so connecting with it costs us nothing, right?**

Not necessarily. The Claude for Manufacturing plugin's access ladder, which ranks seven ways to connect a plant system, has its Tier 2 evaluation look at a community MCP server's licence and also at what the server depends on. A free MCP that needs a paid commercial driver, such as a JDBC licence or a vendor SDK, is not free. The same evaluation records the publisher, the maintainer and when the server last changed. That check matters for cost of a different kind: in the ladder's words, "A stale community server is a fork you will own."